**Q: An AI tool summarized a dense report for me beautifully, then cited a paper that doesn't exist. I figured it writes by pulling up finished answers, so how can a reference be fake?**

It doesn't produce answers that way. As Claude Academy's course "AI capabilities and limitations" explains, a large language model builds every answer one token at a time by predicting what should come next. The course calls this mechanism Next Token Prediction. It accounts for both halves of your experience: prediction is excellent on well-worn paths such as summarizing or reformatting, and it can also produce things that sound true and aren't, such as a confidently invented citation. The course teaches you to identify where fabrication concentrates and to recognize when prediction alone isn't enough for a task.